**Everyone on our team is suddenly being asked to approve settings that come from our bootstrap URL in Claude Desktop. We turned that off ages ago with `trustBootstrapLocalExec`, didn't we?**

You did, but under a name that has since been retired. Claude Desktop v1.40609.0 (2026-08-27) deprecated `trustBootstrapLocalExec` in favor of `trustBootstrapDelivery`. The old name was accepted until October 7, 2026, 12:00 PM Pacific Time.

After that cut-off the key reads `false`, and each user is asked to consent to bootstrap-delivered values, meaning configuration served from a bootstrap URL. Replace the old key with `trustBootstrapDelivery` in your configuration.